A sales analyst, Kenji, has Claude building a quarterly review deck in Google Slides while he watches it beside the chat. He asks for a bar graph of regional revenue and does not get one, and a text change he requested has not shown up on screen either.

Both symptoms match current limitations of live editing, the feature in which Claude edits Google Docs, Sheets, and Slides in a pane next to the conversation on Claude on the web and Claude Desktop. Claude can't add charts to Google Slides, so the graph is not something it can place in the deck. Slides edits may also not appear live in the pane. To look at the deck outside the pane, Kenji can select "Open in Google" on the file's card in the chat.